**An unstored `reply_mode`: three possible behaviors**

`reply_mode` is unstored when a Claude Tag channel's JSON shows `null` and a read of what applies gives the source `default`. Claude's behavior then follows one of three cases:

- A person chose a mode in Slack that isn't stored: that mode still applies.
- A person attached the channel to an on-call setup before Claude's first use: it can start at `always_awake`, and that person can pick another mode.
- Neither happened: Claude uses `automatic`.

The Claude Tag API is in beta for Claude Enterprise organizations only.